**Inline PDF support on `/v1/messages`**

PDF support in the Claude Messages API is marked "Yes" for zero data retention (Legacy ZDR and the beta Enterprise Frontier Safeguards ZDR) and "Yes" for HIPAA readiness. The HIPAA rating has a condition: it applies to a PDF sent inline in the `/v1/messages` request. A PDF supplied through the Files API (`/v1/files`) doesn't get HIPAA eligibility, and the Files API itself is eligible for neither arrangement.